# Large requests can fill a Claude batch before the count does

Suppose 40,000 Claude requests add up to 300 MB. The count is well below 100,000, yet the set is too big to submit as one batch, because it exceeds 256 MB. The reverse also happens: many tiny requests can reach 100,000 while staying small in bytes. Both numbers are limits on a single Message Batch in the Message Batches API, and the first one reached applies.